**From the web to the terminal, and visible Bedrock auth output**

Bedrock users who needed to authenticate started seeing the output of `awsAuthRefresh` in Claude Code 2.0.24, which displays it when auth is required. People working in Claude Code Web got a route to the CLI in that same version. The changelog lists it as "Claude Code Web: Support for Web -> CLI teleport".